**Function Health on the Claude marketplace: which tools?**

Three. The Function Health listing on the Claude marketplace has a section headed "Tools," and it names Health Summary, Biomarkers, and Health Action Plan / Meal Plan. The third one is a single entry with a slash in its name, so the action plan and the meal plan are listed together as one tool and the count stays at three. For context, the same listing describes Function Health as "Lab test insights, health answers, nutrition plans" and says that Function members can securely view lab test results, ask health questions, and get nutrition plans.